**Q: Sketching an architecture diagram for a Claude desktop agent. Which box moves the mouse, and which box stores the screenshots?**

The mouse belongs in your box. Computer use on the Claude API is a client-side tool, meaning that your application supplies the desktop environment and executes every action Claude requests. Claude asks for a click or a screenshot; your code performs it and sends back the result.

Anthropic's box does real-time processing of the screenshots and action requests. It does not host the environment, and it does not retain that data, so don't draw a desktop or a screenshot store on Anthropic's side. On your side, draw the environment as a sandbox, such as a dedicated virtual machine or a minimally privileged container, because computer use requires one.